**Q: What does the `between_tools` thinking type do, and what does its flag in Claude's beta Models API actually guarantee?**

With thinking type `between_tools`, thinking is turned off, and any short progress updates the model writes between tool calls come back as thinking blocks. That is the definition in Anthropic's reference for the beta Models API.

The flag lives in the `BetaThinkingTypes` object. It is false exactly when a request that sends `between_tools` gets a 400 from that model. A true value is a narrower promise than full acceptance, because a request that sends `between_tools` can still be rejected for another reason. One such reason is an effort level that the model does not allow with thinking off.